To learn the availability stages of Claude Mythos 5, or its capabilities and API changes, a developer reads the same Claude Platform page that a Claude Fable 5 user would read, because the two models are documented together. The shared page carries the Fable name in its title, "Introducing Claude Fable 5", and its URL is `https://platform.claude.com/docs/en/about-claude/models/introducing-claude-fable-5.md`.